A developer moving a schema-constrained request from an SDK's `.parse()` method to a direct `messages.create()` call should check the parameter name. The `.parse()` version may have used `output_format`, a convenience that some Claude SDK methods accept and that cannot be assumed everywhere. At the level of the Claude API itself, the response format for JSON outputs (part of structured outputs) is set by the `format` field within `output_config`, and `output_config.format` is the canonical parameter.